A $500.00 spend limit appears as the string "50000" when an organization billed in USD lists its limits through the Claude API's beta endpoint `GET /v1/organizations/spend_limits`. The figure is counted in cents because it uses the minor unit of the billing currency, and it is a decimal string for a non-negative integer, not a JSON number. The ISO 4217 code that identifies the organization's billing currency is in the `currency` field, and the value itself is in the `amount` field.